Farid is writing an internal list of approved tools for a Claude for Enterprise organization that uses the HIPAA configuration under its Business Associate Agreement (BAA) with Anthropic. Two requests sit on his desk. A developer wants to continue coding work from her phone, and the platform group wants to send all Claude Code traffic through its own gateway.

Neither belongs on the covered list. Under the HIPAA configuration, the BAA doesn't cover Claude Code in the Claude mobile app. It also doesn't cover Claude Code when it is routed through a third-party cloud provider or through a gateway. What that configuration does cover includes local sessions in the Claude Code CLI and the Code tab in Claude Desktop.

For anything else people ask about, Farid checks Anthropic's HIPAA Implementation Guide, hosted at trust.anthropic.com, which holds the full list of Eligible Services.